**Recognizing that an enforced spend limit was reached (Rust)**

A batch script calling the Claude API from Rust might need its own branch for the case where an enforced spend limit has been reached. Singling out one failure like this is done with the API error's code, not its message text. The method that gives the code is `error_code()`, and the value to compare with is `ErrorCode::EnforcedSpendLimitReached` from `anthropic::error`.

```rust
use anthropic::{error::ErrorCode, CallError};

match client.messages().create(params).await {
    Ok(message) => println!("{}", message.text()),
    Err(CallError::Api(error))
        if error.error_code() == Some(&ErrorCode::EnforcedSpendLimitReached) =>
    {
        eprintln!("Stopping: {error}");
    }
    Err(error) => return Err(error.into()),
}
```